The Python, Go, Java, and PHP SDKs form a group of four with their own rule for Resumable Messages (beta) on Claude Models on Google Cloud (Google managed). When prompt caching is also in use, a developer on any of these SDKs sends an identical `max_tokens` value in each request of the turn. Doing so takes the place of the platform's other caching rule, which is to order the request body so that `messages` comes before `resumption` and before other top-level fields that change.